**Handling failures for the service-account-from-workspace delete. Any specific error code to look for, and where does it show up?**

The Claude API's Remove Workspace From Service Account endpoint (`DELETE /v1/organizations/service_accounts/{service_account_id}/workspaces/{workspace_id}`) can return the error code `sandbox_egress_restricted`, which comes with HTTP status 403. You find the code in the response body, as the value of `error.details.error_code`, so read that field to identify it. Your handler should cover more than this one code. Like any method, the endpoint can also return the Claude API's general HTTP errors, and it returns 400 when the target workspace is archived.